**If my async hook fires five times in a row, does Claude Code reuse one process?**

No. Every execution of an async hook in Claude Code starts its own background process. An async hook is a `type: "command"` hook with `"async": true` set, like this one:

```json
{
  "hooks": {
    "PostToolUse": [
      {
        "matcher": "Write",
        "hooks": [
          { "type": "command", "command": "/path/to/run-tests.sh", "async": true }
        ]
      }
    ]
  }
}
```

Here, five `Write` calls produce five separate processes running `run-tests.sh`, one per execution. Because Claude carries on working without waiting, a slow script from one write can still be running when the next write launches another copy, so design the script with that in mind.